**Does Anthropic parse the path segments of a SPIFFE ID when applying a federation rule, or is it plain string matching?**

`subject_prefix` treats the SPIFFE ID as opaque text. The ID is a URI string carried in the `sub` claim of the JWT-SVID, the token a SPIRE workload presents for Claude API access. A federation rule offers three ways to match it:

- An exact `subject_prefix`, such as `spiffe://prod.example.com/ns/inference/sa/worker`.
- A prefix with a trailing `*`, such as `spiffe://prod.example.com/ns/inference/*`.
- A Common Expression Language (CEL) `condition`, for more complex patterns.

Pick the most specific match the workload allows. The wildcard form is appropriate only when every workload registered under that path should map to the same Anthropic service account.